Being sent to GitHub while trying to add a repository to a Claude chat or project is expected behavior for someone who hasn't authenticated with GitHub yet. Authentication has to come first, and the redirect is how the user completes it. This step is a precondition of Claude's GitHub integration, the feature that supplies repository content to Claude as context for software development tasks.